`OnCreatorRoleReceived(IBOCreator* creator, IBOData* data)` is a handler in the Zoom plugin's breakout room workflow example for the Zoom Windows Meeting SDK. `IBOCreator` is the interface of the Creator role, which creates and configures breakout rooms. The handler first configures options with `ConfigureBreakoutRooms(creator)`, then creates each room by passing a wide-string name to `creator->CreateBO()`.

```cpp
void OnCreatorRoleReceived(IBOCreator* creator, IBOData* data) {
    // Step 1: Configure options
    ConfigureBreakoutRooms(creator);
    
    // Step 2: Create rooms
    creator->CreateBO(L"Team Alpha");
    creator->CreateBO(L"Team Beta");
    
    // Step 3: Wait for onCreateBOResponse callback...
}
```